**We run our own PostHog instance, and a sister team is on EU Cloud. I assume the Claude Code plugin won't work for either of us?**

That assumption is mistaken, because the PostHog plugin for Claude Code supports both setups. The team on PostHog's EU Cloud can append a query string to the MCP URL:

```
?region=eu
```

Your self-hosted instance is supported through an environment variable:

```
POSTHOG_BASE_URL
```

The two mechanisms are separate: `?region=eu` goes on the end of the MCP URL for EU Cloud users, while `POSTHOG_BASE_URL` is the route for self-hosted PostHog instances.